**Q: What does the message look like when a resource I'm watching changes on an MCP server?**

It arrives as a `notifications/resources/updated` notification on the stream that your `subscriptions/listen` request opened. This example follows the Model Context Protocol (MCP) specification version 2026-07-28 and assumes a listen request with `"id": 1` that listed `file:///project/config.json` in its `resourceSubscriptions` filter field:

```json
{
  "jsonrpc": "2.0",
  "method": "notifications/resources/updated",
  "params": {
    "_meta": {
      "io.modelcontextprotocol/subscriptionId": 1
    },
    "uri": "file:///project/config.json"
  }
}
```

The `uri` names the resource that was updated, and `io.modelcontextprotocol/subscriptionId` repeats the `id` of the listen request.